Forcing more consults does not automatically improve a mixed workload. In Anthropic's testing, an Opus executor prompted to call its advisor model more often began over-calling on tasks that open with a step needing no plan. That offset a gain of about 7 to 10 percentage points in pass rate on tasks where it had called too rarely, leaving the overall result roughly flat. The prompt tested was a close variant of the Opus checkpoint block for the advisor tool, which is in beta on the Claude API.